# Troubleshooting: "I Stopped My MCP Tunnel Stack. Am I Finished?"

**Applies to:** MCP tunnels on Claude Platform (research preview), deployed with Docker Compose.

**Symptom.** The containers are down, and you are unsure whether the tunnel token has been dealt with.

**Explanation.** Stopping the stack is only the first step of either procedure. The step that invalidates the tunnel token and detaches the domain is archiving. Open the **MCP tunnels** list in the Claude Console and archive the tunnel there. During breach response, archiving over the API is also an option. What else is needed depends on why you stopped the stack.

**Case A: planned decommissioning.** The full sequence has three parts. Stop the stack:

```bash
docker compose down
```

Archive the tunnel in the Console, then delete the stored credentials:

```bash
sudo rm -rf data
```

Neither `config/` nor `docker-compose.yaml` holds secrets. Leave them in place if you expect to re-provision, or delete them too.

**Case B: suspected compromise.** The stop command for this case is `docker compose down --timeout 0`, and the upstream MCP servers are detached before archiving. Afterward, report the suspicion to Anthropic support. Service comes back on a freshly provisioned tunnel, not on the archived one. Rotate any OAuth tokens that the affected MCP servers issued, and review the logs for the suspected window before the fresh tunnel goes online.